Create a Telemetry Destination, which registers an OpenTelemetry collector for an organization, looks nearly alike in the examples for the Claude API, Claude Platform on AWS, and Google Cloud (Anthropic managed). All three send `anthropic-version: 2026-10-21` and the JSON body below. They differ in host and URL (`api.anthropic.com`, `aws-external-anthropic.$AWS_REGION.api.aws`, `claude.googleapis.com`), in authentication (API key, AWS SigV4, Google access token), and in the `anthropic-workspace-id` header, which only the AWS example sends.

```json
{"endpoint_url": "https://gateway.example.com", "workspaces": {"type": "all"}}
```